**Here's a puzzle from our Go backend: the same "no thinking" setting works for some Claude Opus 5 calls and fails with a 400 for others. The failing ones use `max` effort. Are the two related?**

Yes, the combination is the cause. On Claude Opus 5, disabling thinking (Claude's internal reasoning) is accepted only when effort, the cost-quality setting, is `high` or lower. Pairing it with `xhigh` or `max` returns a 400. In the Anthropic Go SDK the disable setting looks like this:

```go
Thinking: anthropic.ThinkingConfigParamUnion{OfDisabled: &anthropic.ThinkingConfigDisabledParam{}},
```

You have two fixes. Keep `OfDisabled` and bring `Effort` under `OutputConfig` down to `high` or lower, with `high` being the Opus 5 default. Alternatively, keep `max` and leave `Thinking` unset, which runs adaptive thinking on Opus 5, meaning Claude decides when and how much to reason.